# Troubleshooting Claude Science SSH connections

These entries cover machines that you connected to Claude Science over SSH from the Claude desktop app.

### Claude can't run Claude Science code on the machine

Update the desktop app first. When the update doesn't solve it, also turn on **Let Claude Science run code on this computer**. Despite the name of that switch, the code keeps running on the machine you connected.

### The sandbox won't start on the machine

The sandbox limits which files and sites code can reach. When it can't start, Claude can run analysis code without it. In desktop app version 19.28495 or later, the app asks whether to run code there without a sandbox, and you select **Allow**.

You won't always see this question. It appears only in chats that you write in the desktop app. The app doesn't ask in the new version of projects, and it doesn't ask in most chats on Team and Enterprise plans.

### Code doesn't reach the GPU

Check the app version. Claude Science code can use the NVIDIA GPUs of a Linux machine from version 19.9903 onward. If the machine is a cluster, or the code still can't get to the GPU, ask Claude to do the GPU work with plain SSH commands. Shell commands over SSH run as you, with no sandbox.

### Claude can't connect to Ubuntu in WSL

For Ubuntu in Windows Subsystem for Linux (WSL 2), the Ubuntu window has to stay open or minimized while Claude works, and you need to open Ubuntu again after a restart. If the connection still fails, check the address in the Ubuntu terminal:

```bash
hostname -I
```

Compare the result with the address in the `username@address` host that you entered.